"Claude Rearview Roadmap Review: December 2026" is the title of a live webinar that Anthropic scheduled for December 17, 2026, from 1:00 to 2:00 PM PT. The Anthropic product team was to use the hour for a look back at what had shipped, including what each change means for an organization's admins and users. The announcement listed Steph Soderborg, of Product Strategy & Operations at Anthropic, as the featured speaker.